The table of already-seen record IDs in a newspaper publisher's security pipeline keeps growing. A developer proposes a nightly cleanup that removes anything older than a week.

That would break deduplication for Security posture activities. An integration with the Compliance API Activity Feed runs a daily re-read over a 15-day window, and an activity whose `id` was deleted too early would be stored again as if it were new.

The safe cleanup depends on one piece of bookkeeping. Each time a daily re-read completes, the integration records the time at which that re-read started. A stored activity `id` may then be deleted only if it was stored more than 16 days before the latest recorded start. The comparison uses the time the integration stored the `id`, and the reference point is that recorded start, so both timestamps need to be saved.